A meeting-notes tool retries refused requests on another Claude model, sometimes attaching the half-finished answer and sometimes refreshing a timestamp in a message. Retries of both kinds fail with this 400 error:

```text
fallback_credit_token: request body (including render-shaping fields such as tool_choice/thinking) does not match the original refused request
```

The error comes from fallback credit, a beta (`fallback-credit-2026-07-01`) in which a refusal's token earns the retry a credit for cached input. It has two causes with different fixes.

In the first, the partial response was appended as an assistant message, and it doesn't match or isn't accepted. The tool resends the request without the assistant message and keeps the token. In the second, a field, a message or a beta differs from the refused request, as with the refreshed timestamp. The tool restores the original value or retries without the token.